**Questions and answers: broad feeds and narrow ones**

These answers draw on the Regulatory Source Catalog used by reg-feed-watcher, a skill of the regulatory-legal plugin in Anthropic's claude-for-legal repository. Its URLs were verified as of May 2026.

*Is Congress.gov RSS enough for tracking legislation?*
It is narrower than the API. The pre-built feeds at congress.gov/rss cover bills presented to the President, most-viewed bills and floor activity. The JSON API at `https://api.congress.gov/v3/bill` covers federal bills, laws and committee reports, and it requires a free key from api.congress.gov/sign-up.

*Which CFPB address covers the most?*
The catalog names the activity log at `consumerfinance.gov/activity-log/` as the broadest single URL. The Newsroom at consumerfinance.gov/about-us/newsroom/ covers rules, enforcement, circulars and the blog and has an RSS subscription on the page. Major rules also show up in the Federal Register.

*Does DOJ's main feed separate its divisions?*
No. `https://www.justice.gov/news/rss` mixes press releases from across the department, including the Civil, Antitrust and Civil Rights Divisions, and must be filtered by topic on the client side. The Antitrust Division lists several Atom/RSS feeds of its own, split by content type, at `https://www.justice.gov/atr/news-feeds`.

*How can HIPAA enforcement be followed by RSS?*
The catalog found no direct feed for HHS OCR, which handles HIPAA enforcement, settlements and guidance. The department-wide press-release feed at `hhs.gov/rss` covers OCR.

*Is there a feed for export controls?*
No public RSS was located for Commerce's BIS, which posts export control updates, the Entity List and final rules. The cleanest list is its Federal Register notices index at `bis.gov/regulations/federal-register-notices`.